# Voicemails and Zoom Rooms Compared: Two Tags in the Zoom Phone API

The Zoom Phone endpoint inventory in the Zoom plugin's rest-api skill (anthropics/knowledge-work-plugins) sorts 354 operations into 47 tags, each tag being a group of related endpoints. Voicemails and Zoom Rooms are two of them, and their paths share the base URL `https://api.zoom.us/v2`.

**Size and scope.** Voicemails has 7 operations. They list voicemails for a user or for the account, get details either from a call log or by voicemail ID, download a voicemail, delete one, and update its read status. Zoom Rooms has 10 operations, which list, add, get, update and remove rooms, and assign or remove a room's calling plans and phone numbers.

**Path layout.** All 10 Zoom Rooms operations sit under `/phone/rooms`. The Voicemails operations are split, with some under `/phone/voice_mails` and some under `/phone/users/{userId}`.

**The single-item path.** Each tag has one path, keyed by an ID, that accepts the same three HTTP methods. The table gives each operation with its operation ID, the name Zoom's OpenAPI document assigns it.

| Method | `/phone/voice_mails/{voicemailId}` | `/phone/rooms/{roomId}` |
|---|---|---|
| GET | Gets voicemail details (`getVoicemailDetails`) | Gets a Zoom Room under a Zoom Phone license (`getZoomRoom`) |
| PATCH | Updates the voicemail's read status (`updateVoicemailReadStatus`) | Updates the Zoom Room (`updateZoomRoom`) |
| DELETE | Deletes the voicemail (`deleteVoicemail`) | Removes the room from a Zoom Phone account (`RemoveZoomRoom`) |

The PATCH on a voicemail is described narrowly, as a change of read status, whereas the PATCH on a room is described as a general update of a Zoom Room under a Zoom Phone license. Capitalization also varies: `RemoveZoomRoom` begins with a capital letter, and the other five operation IDs in the table begin in lowercase.